`401 authentication_error: Authentication failed` was all that a brewery's inventory-forecasting service got when it offered its SPIRE-issued token to the Claude API. The developer had been guessing at setting names and copying them from a colleague's shell history.

The service uses Workload Identity Federation (WIF), which authenticates workloads with short-lived identity tokens from their own identity provider. WIF has environment variables, validation rules, profile configuration, and its own documented errors, and the WIF reference specifies all four. One such variable is `ANTHROPIC_IDENTITY_TOKEN_FILE`, set to the path of a file that holds the token.

That `401` response is opaque, so the developer checks the authentication history page in the Claude Console for the deny reason, then compares the setup with the WIF reference. With SPIRE, the most common cause is a mismatch between SPIRE Server's `jwt_issuer` and the URL registered as the federation issuer.